**Timeline: early moves that shape an agent's path to production**

Anthropic's forward deployed engineering (FDE) team is often asked how long it takes to get an enterprise agent into production. In its experience, the build itself is rarely the long pole, meaning the part that sets the overall schedule. The long poles are environment setup, system access, expert availability, scope definition, and sign-off. Several practices in the team's playbook are tied to particular moments.

**Before kickoff.** Teams check technical readiness. This is one of three ways they shorten the timeline; the others are naming subject matter experts with time actually allocated and agreeing acceptance criteria with the approvers up front.

**Ahead of the build.** In some cases, Anthropic's engineers review the company's release processes and governance frameworks and recommend changes to adapt them for agent building.

**At go-live sign-off (Phase 4).** The early agreement on acceptance criteria pays off here, provided it involved the right stakeholders. The approvers set the bar themselves and asked for the evidence, so they are confirming something they already defined.

**At rollout (step 12).** The team chooses among releasing the agent all at once, releasing it for certain case types first, or running a time-boxed pilot. A phased rollout begins with the case types where the agent performed best in production shadow mode, when it ran on live cases without its outputs being acted on. The scope widens afterward.

**In maintenance (step 13).** Anthropic's engineers help the agent's owner bring it into the company's existing release process. Changes to prompts, tools, or the model are reviewed, tested against the eval suite, and rolled out in stages, like changes to any other production system.